**What `verifyAccessToken` returns in the TypeScript MCP authorization example**

`verifyAccessToken(token)` is the token verifier in the TypeScript Model Context Protocol (MCP) authorization example for protocol version 2026-07-28. After `jwtVerify` accepts the JWT and yields its claims as `payload`, the function returns an `AuthInfo` object. `clientId` comes from `client_id`, falling back to `azp`. `scopes` is the `scope` claim split on spaces, `expiresAt` is `exp`, and `resource` is the MCP server URL.

```typescript
return {
  token,
  clientId: String(payload.client_id ?? payload.azp ?? ""),
  scopes: typeof payload.scope === "string" ? payload.scope.split(" ") : [],
  expiresAt: payload.exp,
  resource: MCP_SERVER_URL,
  extra: { sub: payload.sub },
};
```